Omar shares a `/build-status` command with his team through a Claude Code mod. It adds a line to his terminal transcript, but a colleague reports running the command and getting no response at all.

The mod adds that line, called a row, with `$.ui.place` (Claude Code v2.1.314 or later), and the call doesn't always result in a visible row. The `command.run` hook, which handles the command, can cover that gap by checking `isPlaced` on the result. If the row was drawn, the hook returns an empty object. Where nothing draws the row, it replies with the same message as text:

```javascript
on('command.run', { command: 'build-status' }, async ($) => {
  const placed = await $.ui.place({ id: 'build-status' })
  return placed.isPlaced ? {} : { text: 'Build: passing' }
})
```

The colleague now sees `Build: passing` either way.